**What's inside `dev_ui/` in the claude-quickstarts computer-use-best-practices project?**

It contains three developer UIs and one stylesheet. `trajectory_viewer/` is a Streamlit viewer for transcripts of recorded runs. `tool_panel/` is a FastAPI tool-tester for exercising tools by hand, with a form for each tool and click-to-coordinate support. `localization_demo/` is a label-localization demo that shows the resize/rescale round-trip.

All three share design tokens defined in `assets/anthropic.css`, which also sits under `dev_ui/`. The two frameworks are easy to mix up: Streamlit powers the transcript viewer, and FastAPI powers the tool panel. Reach for the viewer to review what an agent did during a run, and for the panel to try a single tool yourself.